# Self-test: true or false about Claude API conversations in TypeScript

Each statement concerns the Claude API as used through `@anthropic-ai/sdk`. Decide before reading the answer.

**1. A `messages` array may open with an `assistant` entry that welcomes the visitor.**
False. The first message has to carry the role `user`.

**2. Two `user` entries in a row are valid.**
True. Consecutive messages with the same role are permitted, and the API folds them into one turn.

**3. `Anthropic.RateLimitError` has nothing to do with `Anthropic.APIError`.**
False. It extends `Anthropic.APIError`, as do `Anthropic.BadRequestError` (a bad request) and `Anthropic.AuthenticationError` (an invalid API key). The base class supplies a typed `status` field. A `RateLimitError` calls for a later retry.

The last two statements concern compaction, a beta feature on Fable / Mythos 5/5.1/5.2, Opus 4.6+, and Sonnet 4.6+ that automatically summarizes earlier context on the server in long conversations.

**4. With compaction enabled, this line stores the reply correctly.**

```typescript
messages.push({ role: "assistant", content: replyText });
```

False, where `replyText` is just the extracted string. The API returns a `compaction` block that later requests have to include, so the complete content is appended:

```typescript
messages.push({ role: "assistant", content: response.content });
```

**5. Code that calls `client.beta.messages.create` for compaction uses the beta types.**
True. The history is declared as `Anthropic.Beta.BetaMessageParam[]`, and the readable reply is pulled out with a type guard on the beta text block:

```typescript
const replyText =
  response.content.find(
    (b): b is Anthropic.Beta.BetaTextBlock => b.type === "text",
  )?.text ?? "";
```

The string from this expression is suitable for display, while the history keeps `response.content`.